# Welcome memo: your vault access in Claude Managed Agents

You now have the developer role in our API workspace, which gives you access to vaults, the credential stores that Claude Managed Agents sessions draw on. Four points will save you time in your first week.

**Your access covers the workspace.** Vaults are scoped to the API workspace. Anyone with the developer role or a higher one can create vaults, read them and attach them to sessions. That includes vaults your teammates created, and they have the same abilities with yours.

**Reading shows metadata only.** Secrets are write-only, so no read of a vault returns a secret value. If you need the text of a key that someone stored last month, the vault will not give it to you.

**Store the smallest key that does the job.** An agent is able to do everything that its key permits. A key with broader permissions than the task calls for increases the damage possible if the agent acts in an unexpected way. Apply that rule to the `secret_value` of every credential you add:

```json
{
  "display_name": "Notion API key for sandbox",
  "auth": {
    "type": "environment_variable",
    "secret_name": "NOTION_API_KEY",
    "secret_value": "ntn_your-secret-here",
    "networking": {
      "type": "limited",
      "allowed_hosts": ["api.notion.com"]
    }
  }
}
```

**Check the sandbox type first.** The credential above has the type `environment_variable`, which relies on Anthropic-managed egress to substitute the secret into outbound requests. Self-hosted sandboxes do not support this type, so it is not an option for an agent that runs in one.